When a person who holds a Claude for Government admin API key leaves or moves to another role, the key keeps working. It has no expiry date and no link to whoever created it, so it can still read the audit events or usage reports that it was created for. Revoking the key is the step that ends its access.